**Claude Tag and VPC Service Controls perimeters**

*Q: Our Google Cloud projects sit inside a VPC Service Controls perimeter. Will that interfere with a Claude Tag Google Cloud identity connection?*

It can. When a project that the connection uses is inside a perimeter, the perimeter can refuse Claude's requests. Check each of these requests separately:

| Request | API | Project to check |
| :- | :- | :- |
| Exchange Claude's token | `sts.googleapis.com` | The workload identity pool's project |
| Act as the service account, if the connection names one | `iamcredentials.googleapis.com` | The service account's project |
| Call a Google API | For example `storage.googleapis.com` | The project that holds the resource |

If a request's project is inside a perimeter that restricts that API, add an ingress rule, which admits the request, to that perimeter.